Samir leads developer tooling at a game studio and wants a Go script that reads, and sometimes changes, the centrally controlled setup for Claude Code in his organization. He stalled while drafting it because he could not work out which ID to pass.

No ID is needed. The Anthropic Go SDK reaches the organization's Claude Code managed settings configuration through the beta service `client.Beta.Organization.ClaudeCode.ManagedSettings.Configuration`, and its path, /v1/organizations/claude_code/managed_settings/configuration, has no placeholder. Each method takes only a context and a params value:

```go
var query anthropic.BetaOrganizationClaudeCodeManagedSettingConfigurationGetParams
current, err := client.Beta.Organization.ClaudeCode.ManagedSettings.Configuration.Get(ctx, query)

// params is a filled-in anthropic.BetaOrganizationClaudeCodeManagedSettingConfigurationUpdateParams
updated, err := client.Beta.Organization.ClaudeCode.ManagedSettings.Configuration.Update(ctx, params)
```

`Get` reads the configuration with a GET request, and `Update` changes it with a POST. Samir gets an `*anthropic.BetaClaudeCodeManagedSettingsConfiguration` back from either call.